**After a rejected bucket attach, do I need rollback logic to undo half-applied workspace settings?**

Usually not, but read the error first. When an Admin API request that attaches your customer-owned bucket under Enterprise Frontier Safeguards (EFS, in beta) fails, look at `error.details.error_code`. A failure with any of these codes changes nothing:

- `human_review_on_with_external_storage`
- `approval_required`
- `baa_confirmation_required`
- `workspace_policy_violation`
- `transcripts_storage_required`
- `storage_not_attachable`
- `storage_profile_mismatch`

The exception is an error whose `message` lists changes that were saved. Those changes did apply, so have your script log or display the `message` rather than branching on the code alone.